Sometimes a contract review in Claude comes back as a summary of suggested edits, while the agreement itself has no markup. A user who wants the changes shown in the actual document can fix this by being explicit about the deliverable. The wording to send Claude is a request for "a redlined Word document with tracked changes and margin comments."